Omar, an IT administrator, is about to push his company's first managed settings for Claude Code so that conversations can fill a million tokens before compacting. Many staff use the Desktop app, some on Windows inside WSL, and he doesn't want the rollout to disturb them. His file holds a `modelSettings` entry that sets the auto-compact window per model version, and two extra steps apply. On a computer that runs the Desktop app and has no managed settings yet, he also sets `parentSettingsBehavior` to `"merge"` so Desktop's own policy still applies:

```json
{
  "parentSettingsBehavior": "merge",
  "modelSettings": {
    "claude-opus-5-5": { "autoCompactWindow": 1000000 }
  }
}
```

Desktop also turns off WSL sessions on managed devices. Because some of his Windows Desktop users work in WSL, Omar has to allow WSL sessions as well.